Session creation returns a 400 error for an appliance-repair assistant on Claude Managed Agents, although its two lists seem to agree. The cloud environment uses `limited` networking, and `web_fetch` is enabled:

```
allowed_hosts:   ["example.com"]
allowed_domains: ["docs.example.com"]
```

Since October 7, 2026, with `limited` networking, creating a session fails with a 400 error when an enabled web tool's `allowed_domains` has an entry that is not within the environment's `allowed_hosts`. A session update that adds such an entry fails the same way. An `allowed_hosts` entry matches one exact host unless it starts with `*.`, so `docs.example.com` is not within `["example.com"]`.

Either list can be changed to clear the error. The developer adds `docs.example.com` to `allowed_hosts` if the assistant needs those manuals, or removes the entry from `allowed_domains` if it does not.